**Q: My manager wants one presentation, but the material is scattered across a market research report, a data export and an analysis that a colleague wrote. Is Claude for PowerPoint any good for that kind of job?**

Yes, file upload in Claude for PowerPoint is useful precisely when you build a presentation from multiple source documents. Add the research report, the data export and your colleague's analysis with the plus button in the add-in. Claude then pulls the relevant information from the uploaded files into properly formatted slides, which gives you a way to bring material from several documents together in one deck.